After updating Claude Code, Ingrid, a library maintainer, finds that asking for a proposal opens a side panel and leaves Claude free to edit. She preferred the earlier behavior, where Claude researched and waited for her approval.

She is seeing the plan sidebar (v2.1.346 or later, in fullscreen sessions at least 110 columns wide), which keeps the current permission mode. Plan mode, in which edits through Claude's file tools are usually blocked until she approves, is still reachable in two ways.

For a single session, she launches with a flag:

```bash
claude --permission-mode plan
```

For all sessions, she turns the sidebar off. From a session that has the sidebar, she runs `/plugin`, searches the **Built-in** tab for the `cc-plugin-plan` mod, and disables it. Afterward, `/plan` and `Shift+Tab` enter plan mode again.